Before recommending a new monitoring setup, a technical product manager always checks how mature a feature is. He had read that Claude agents could now send step-by-step records to monitoring tools and wanted to know its release stage. When Anthropic announced OpenTelemetry traces on the Claude Platform on October 14, 2026, the feature was available in public beta. It covered traces from Claude Managed Agents, the Messages API, and Anthropic SDKs, sent to any OpenTelemetry tool. In his write-up for the team, he can describe it as a public beta as of that date and point engineers to Anthropic's docs, which the announcement named as the place to get started.